**Self-hosted Agent Proxy rollouts: wait before checking**

A rollout of Claude Code's self-hosted Agent Proxy follows a change to its Kubernetes Deployment, and it has to finish before you check the proxy. While it is in progress, old pods can still serve requests. Those pods run with their old settings, old secrets file, and old request hook. A check that lands on one of them can pass without having tested the change you made.